**What `clear_at` changes, and what it leaves alone**

`clear_at` is a beta field on a system entry in the Claude API's `messages` list. With the value `"next_user_message"`, the entry becomes a turn-scoped system message, and Claude is given its instruction until the next user message. The field limits how long the instruction lasts, but the entry itself remains in the list. Retaining it lets the prompt cache go on matching and keeps later thinking blocks valid. In Python, with the beta `mid-conversation-system-clear-at-2026-08-21` in `betas`:

```python
messages.append(
    {
        "role": "system",
        "content": REMINDER,
        "clear_at": "next_user_message",
    }
)
```

`REMINDER` is the instruction text.